**`kubectl get svc cma-server` with `jsonpath`: printing the server's IP**

`kubectl get svc cma-server` with the `jsonpath` below prints the IP address of the self-hosted Claude Managed Agents server on Kubernetes. Run it once the server is installed:

```bash
kubectl -n cma-server get svc cma-server -o jsonpath='{.spec.clusterIP}'
```

Sandboxes in `closed` egress mode have no DNS, so they depend on this value. Write it in `cma-values.yaml` as the `address` of the `egress.closed.hosts` entry whose `name` is `cma-server.cma-server.svc`. A server values file with `earlierNames: true` changes the Service name to `cma-onprem`; use that name in the command and in the `name` value.